**Decision guide: should a Managed Agents coordinator define its own subagents?**

In Claude Managed Agents (beta), a coordinator agent with the `multiagent_20261001` type can delegate to two kinds of subagents. Listed agents appear in its roster, `subagents.predefined_agents`. Inline agents are ones the coordinator defines for itself, and `subagents.inline_agents` controls them. The type is available outside Amazon Bedrock, which takes only the older `coordinator` type.

**What happens if the setting is left alone?** Inline agents are on by default. Each one runs on the coordinator's model and has every tool the coordinator has.

**Is the roster there to pin cheaper workers or narrow tool sets?** If so, turn inline agents off with `"inline_agents": {"type": "disabled"}` under `subagents`. The coordinator is then kept to the agents you listed.

**Are dynamic workflows on?** Workflows let the agent start a workflow run for jobs with many pieces, such as hundreds of documents. They are active unless `workflows` is `{"type": "disabled"}`, so omitting the member leaves them on. In that case, the restriction has to be repeated under `workflows`: disable `inline_agents` there and name the same workers in `workflows.predefined_agents`.

**Should workflows stay on?** Write `{"type": "enabled"}` and add a `system` prompt line that says when a run should start. Disable them when the user has said not to use workflows or has asked to keep the agent's cost down.

**Will a short list limit parallel work?** A roster holds at most 20 unique agents, but the coordinator may spawn several copies of any member. One listed low-cost worker can therefore take several pieces of a job in parallel threads, within the limit of 25 child threads per session.